**Headers of the Delete File endpoint (Claude API)**

`anthropic-version` and `anthropic-workspace-id` are the two headers listed for the Claude API's Delete File endpoint, `DELETE /v1/files/{file_id}`. Each one takes a string, and each is marked optional. The curl examples for the direct API, Claude Platform on AWS, Google Cloud (Anthropic managed) and Microsoft Foundry all send the first as `anthropic-version: 2026-10-21`. Only the Claude Platform on AWS example sends the second:

```bash
-H "anthropic-workspace-id: $ANTHROPIC_AWS_WORKSPACE_ID"
```